Mateo runs Claude Code with `--bare` while a formatter rewrites files in the same folder. Claude edited a file, the formatter changed it afterward, and Claude carried on without any notice of the change. Claude also seemed unaware of skills in a folder he had added.

This follows from how bare mode treats system reminders, the notes that Claude Code would normally add alongside prompts and tool results. In bare mode, Claude receives Mateo's prompts and the tool results without those reminders. So it isn't told when a file it edited earlier changes on disk, and it doesn't get the list of available skills, including skills from an `--add-dir` folder.

Before v2.1.286, every `--bare` session still sent system reminders. If Mateo's task depends on those notices, he runs it without `--bare`.